**Four browser members missing from a default setup**

A request that adds Claude's browser toolset with no further configuration gives Claude 27 member tools, although the toolset declares 31. The gap is deliberate: the remaining four show up only after the developer turns them on. Because Claude acts on untrusted open-web content, two of the four should remain disabled as a security measure unless they are actually required. In `browser_toolset_20260801`, the entry for the Claude API's browser use tool, those two are `javascript_exec` and `file_upload`, and the other opt-in members are `read_console` and `read_network`.